# Troubleshooting: `subagent_type is required` in Claude Code and the Agent SDK

**Symptom.** An Agent tool call fails with this message:

```text
subagent_type is required
```

**Terms.** The Agent tool is how Claude starts a subagent, an assistant that works in its own context. The call's `subagent_type` value says which subagent to start.

**Cause.** Two conditions produce the error together: the call omitted `subagent_type`, and the session has no `general-purpose` subagent to fall back on.

**What to check.** Look for `CLAUDE_AGENT_SDK_DISABLE_BUILTIN_AGENTS=1` in the environment. In non-interactive mode and the Agent SDK, that setting strips out all built-in subagent types so that you supply only your own, and general-purpose is one of the built-ins. The built-in `claude` agent is another. It is the catch-all for tasks that don't fit a more specialized agent, has every tool available to subagents, and has no model of its own, following the subagent model order when spawned as a subagent. It also serves as the default agent for a dispatched background session, where the starting permission mode depends on how the session was started.

**Fix.** Choose according to what you intended.

- If you want only your own subagents, keep the variable, and make sure Agent tool calls name a `subagent_type`.
- If you meant to block just one built-in subagent, unset the variable and add a deny rule for that subagent.
- If you want no delegation through the Agent tool, put the tool name `Agent` in the `permissions.deny` array. That stops Claude from starting both built-in and custom subagents with the tool.